Before proposing that some code changes be approved without a person reading them, a director of engineering wants an example from a company that is not an AI lab. Intercom offers one. As cited by Anthropic Deputy CISO Jason Clinton in his July 21, 2026 article "How Anthropic secures its AI-native software development lifecycle," Intercom has shared that it auto-approves 19% of its pull requests. Deployment doubled, while downtime from breaking code changes dropped 35%.

Clinton brought up Intercom to show that Anthropic is not the only organization to have found automated review effective. The director can therefore take three figures to her meeting: 19% of Intercom's pull requests approved automatically, twice the deployment, and 35% less downtime caused by breaking changes.